**Q: With $200 of Ultra plan credits sitting in my Console org, is it safe to assume auto-reload stays quiet until they're used up?**

That isn't a safe assumption. Two separate rules apply in a Claude Console organization linked to a Max, Ultra, or Team plan. The first is spending order: the credits included with your plan are spent first, and credits you've purchased are spent after them. The second concerns auto-reload, the setting that adds credits to your purchased balance. It's based only on the purchased balance and ignores the included credits. When the purchased balance reaches your threshold, it reloads, even if included credits remain. Set the threshold with your purchased balance alone in mind.